# Review comments: an MCP server implementing SEP-2322's persistent workflow

The change under review makes a Task-based echo tool ask for input, following Model Context Protocol proposal SEP-2322 (Multi Round-Trip Requests, created 2026-02-03). Because the SEP is a historical record of the accepted design, check the current MCP specification before merging.

**1. Sequence.** The expected order is that the server sets status `input_required` and can pause, the client sees it via `tasks/get` and calls `tasks/result`, and the server returns an `InputRequests` object. The client then calls `tasks/input_response` with an `InputResponses` object plus the `Task` metadata field, and the server resumes and returns the status to `working`.

**2. The `tasks/result` reply.** While the task awaits input, the result in the proposal's example has `"resultType": "input_required"` and an `inputRequests` map. Its entry is named `echo_input`, with `"method": "elicitation/create"` and params `mode` (`"form"`), `message` and `requestedSchema`. The response also carries `_meta`, whose `io.modelcontextprotocol/related-task` entry holds the `taskId`.

**3. Request IDs.** The reply containing `InputRequests` must reuse the JSON-RPC `id` of the `tasks/result` request. Do not expect the client's answer on that `id`. The answer is a new request with a new `id`, which is the reason the SEP proposed the separate method `tasks/input_response`.

**4. Acknowledgement.** The draft handler sends nothing back for `tasks/input_response`. It should respond. On successful receipt, send a `JSONRPCResultResponse` including the `taskId`:

```json
{
  "id": 4,
  "jsonrpc": "2.0",
  "result": {
    "_meta": {
      "io.modelcontextprotocol/related-task": {
        "taskId": "echo_dc792e24-01b5-4c0a-abcb-0559848ca3c5"
      }
    }
  }
}
```

If an error occurs, send a `JSONRPCErrorResponse`. After acknowledging, the server can proceed with the provided input, and the task status changes to working.